A bug report forwarded by the email-agent demo (anthropics/claude-agent-sdk-demos) has a "Reproducible:" line that reads either "Yes" or "Unknown", and "No" is not among the outputs. "Unknown" appears both when the value was left out and when it was passed as false, because the TypeScript handler treats a missing value as false. The line is driven by the optional `reproducible` parameter of the `forward_bugs_to_engineering` action template, the demo's one-click operation for passing bugs to engineers.

```typescript
const { emailId, priority, affectedFeature, reproducible = false } = params;
const line = `**Reproducible:** ${reproducible ? "Yes" : "Unknown"}`;
```